One third of the tokens for the same quality was the gap between two Claude Opus models in one company's testing. Claude Opus 5.5 was the model that needed the smaller token count, and Claude Opus 5 was the baseline. The result comes from the evaluations run by Box, as reported in Anthropic's article "How to evaluate new models: four best practices from six teams."